A university lab runs its experiment-analysis agent in sandboxes on its own cluster. A graduate student is about to write a script that copies the agent's saved notes into each sandbox at startup and pushes edits back afterward.

With Claude Managed Agents, a memory store (beta) holds such notes across sessions, and self-hosted sandboxes have a built-in way to receive it. The directory the agent sees is not a live mount. The lab's environment worker downloads each attached store into the sandbox before the agent's tools run and keeps that copy in sync with the store, which is the job the script was meant to do.

The platform matters. On Claude Platform on AWS, sessions on self-hosted environments can't attach memory stores, and on Claude Models on Google Cloud (Anthropic managed), memory stores aren't supported for such sessions either.